A release engineer has just watched a failing pipeline recover after a revert. He wants the write-up to help a teammate who was asleep during the whole thing, and he is unsure what it should contain.

In the On-Call Kit from Anthropic, the `lessons.md` incident log records a resolved incident as an incident entry, in this shape:

```
## {{date}} · {{one-line title}} · #{{failure-class-tag}} · {{INC-nnn or thread link}}
- What happened: {{one fresh-reader sentence}}
- Root cause: {{mechanism, with evidence link}}
- Fix: {{what resolved it, who decided}}
- Gotcha / rule: {{the reusable lesson — the reason this file exists}}
```

The heading carries the date, title, failure-class tag and incident number or thread link. "What happened" is one sentence written for someone new to the story. The root cause names a mechanism and links its evidence, and the fix says who made the call. The last field holds the reusable lesson, which the template calls the reason the file exists.